# Troubleshooting: certificate warnings in a self-hosted runner's log

These entries apply to Claude Code self-hosted environments (public beta on Team and Enterprise plans) where sessions use Anthropic-managed git, the mode in which Anthropic serves a session's git traffic, and the runner runs Claude Code v2.1.283 or later.

## `governed git: GIT_SSL_CAINFO is set` or `governed git: GIT_SSL_NO_VERIFY is set`

A `[runner:warn]` line that begins this way appears for each session on Anthropic-managed git when the named variable is in the runner's environment. It describes how the runner treated the variable in three places: its own git, git inside the session, and your lifecycle hooks. Read to the end of the line, because the last part tells you whether anything has to change.

## `did not build the certificate file`

With `GIT_SSL_CAINFO` set, the runner writes a certificate file per session for checking Anthropic-managed git. A `[runner:warn]` line containing this text means the build failed, and the reason is on the same line. In the meantime, git checks Anthropic-managed git against your `GIT_SSL_CAINFO` file as it stands. Fix what the line names. The build depends on these conditions:

- The runner host has a system CA bundle at `/etc/ssl/certs/ca-certificates.crt` or `/etc/pki/tls/certs/ca-bundle.crt`.
- The user that the runner runs as has read access to your file.
- The file's contents are PEM `CERTIFICATE` blocks.
- The file's size doesn't exceed 1 MiB.

## The runner sits behind a self-hosted Agent Proxy

This setup adds a trust requirement of its own: the runner has to trust the Agent Proxy's certificate authorities as well. Confirm that those CAs are trusted when you investigate certificate problems on such a runner.